`auto` is a permission policy in Claude Managed Agents, added on September 10, 2026. Under it, the server evaluates each agent or MCP tool call and picks one of three outcomes: run the call, deny it, or pause for your approval. The `agent.tool_use` and `agent.mcp_tool_use` events report how each call was evaluated in an `evaluation` field, which appears alongside `evaluated_permission`.